# Design note: two places govern personal connectors in Claude Tag

Personal connectors are the tools attached to an individual's claude.ai account. Claude Tag, Claude's presence in Slack, splits control over them between the person and the organization.

**The person's side.** Each member manages **Your connectors** at `claude.ai/customize/connectors/yours`. That page settles which of the member's own tools Claude can use in one-to-one DMs and for tasks the member runs in a channel.

**The organization's side.** The Claude Tag admin page, Organization settings > Claude Tag (`claude.ai/admin-settings/claude-tag`), is where access, behavior, and restrictions for channels are managed. Under **Claude's access** it has a **Personal connectors** tab holding two controls:

- the topics an Owner adds to the sensitive-content check;
- on the Enterprise plan, whether Claude holds every result of a member's connector task until that member reviews it, before anything is posted.

**An exception to per-scope settings.** Most admin settings apply to a scope, which is a channel, a workspace, or the whole organization, and each scope has its own page on the **Channels** tab. The **Personal connectors** settings differ: they cover the entire organization rather than individual scopes.

**Who can make changes.** Most controls on the admin page call for the Owner role in the Claude organization or, for Enterprise plan organizations, the Claude Tag Admin permission. The **Your connectors** page belongs to the account holder.